**Claude Code v2.1.304 and exported variables**

Claude Code v2.1.304 is the version boundary for exported shell variables in Claude Desktop's Code tab. Before v2.1.304, Claude Code doesn't pass exported variables to the commands it runs. On macOS or Linux, if something you set with `export` in `~/.zshrc` or `~/.bashrc` is absent from a command Claude executes, check which Claude Code version the session is running.